A high school civics teacher wants to print handouts before first period, and he expects to change a few lines of the plan to suit his class. He wonders what form the lesson will arrive in and whether the pieces will come one at a time.

With Anthropic's `k12-lesson-plan-creation` skill, the lesson plan, the student materials and the teacher observation template all come in a single output turn, as documents that are both editable and printable. The format depends on the conversation. When the conversation can make Design pages, the skill delivers Claude Docs and Design pages. When it cannot, the skill delivers Word documents instead. In either case the civics teacher can revise the text and print it. The skill also has Claude say "Word document" when making Word files, and "your documents" or "pages" otherwise.